Handing a Python playlist-blurb generator over to the radio station's operations staff means listing every setting the server needs. The service signs in to the Claude API through Okta, and the developer wants the list to be complete.

Set up like Anthropic's Python example for Workload Identity Federation (WIF), which trades an Okta token for an Anthropic one, the service reads five environment variables. `OKTA_ISSUER` is the base of the Okta token URL, with `/v1/token` appended. The other four feed `WorkloadIdentityCredentials`:

```python
WorkloadIdentityCredentials(
    identity_token_provider=fetch_okta_token,  # your function that returns the Okta token
    federation_rule_id=os.environ["ANTHROPIC_FEDERATION_RULE_ID"],
    organization_id=os.environ["ANTHROPIC_ORGANIZATION_ID"],
    service_account_id=os.environ["ANTHROPIC_SERVICE_ACCOUNT_ID"],
    workspace_id=os.environ.get("ANTHROPIC_WORKSPACE_ID"),
)
```

The rule, organization and service account IDs come from `ANTHROPIC_FEDERATION_RULE_ID`, `ANTHROPIC_ORGANIZATION_ID` and `ANTHROPIC_SERVICE_ACCOUNT_ID` by direct lookup. `ANTHROPIC_WORKSPACE_ID` is the only one read with `os.environ.get`.